**How do I limit which sites the agent can look up when my Claude Managed Agents environment is self-hosted?**

Set the limit in the agent toolset. You can turn `web_search` and `web_fetch` off entirely, or keep them on and restrict them with `allowed_domains` or `blocked_domains`.

The toolset is the right place because of where those two tools execute. In a `self_hosted` environment, bash, file operations and code run in your container, but `web_search` and `web_fetch` run on Anthropic's servers, just as they do in a `cloud` environment. Their requests aren't part of your sandbox's network egress, so network rules on your container don't govern them. The environment config can't do it either: for self-hosting it is only `{"type": "self_hosted"}`, with no networking sub-fields.